`ANTHROPIC_IDENTITY_TOKEN_FILE` must contain a new token before each refresh when Workload Identity Federation uses JWTs with a `jti` claim, which are single-use by default. The Anthropic SDK rereads the file on every exchange for a Claude API access token. A refresh that finds an unrotated token fails with `jti_reused`, as does a restarted process presenting a token it already exchanged. Rotate the token well within the minted Anthropic token's lifetime to stay ahead of the refresh schedule.